A teammate says the app "runs on Claude Models on Google Cloud". That phrase spans two offerings, so the code has to supply the answer. Requests going to a host with `aiplatform` in it, such as `aiplatform.googleapis.com`, or a client class named with `Vertex` (Go: `vertex`), point to Google-operated Vertex AI. A client named with `GoogleCloud` (Go: `googlecloud`), or traffic to `claude.googleapis.com`, means Claude Models on Google Cloud (Anthropic managed). When neither these nor the IAM roles settle it, ask which one is in use.